**Q: We use usage tags in Claude Desktop. Is there a setting for making them optional or required on chats and sessions, and what do I get if I leave it out?**

Look at `chatsAndSessions`, an option of the managed setting `usageTags`. Claude Desktop v19.28495.1 added it on 2026-12-15, and it takes one of three values: `off`, `optional`, or `required`. Leaving it unset gives you `off`, so you have to choose `optional` or `required` explicitly. The same release added a second option to `usageTags`, named `header`. Keep in mind that `usageTags` was marked as a beta setting in that release, whose notes also covered 19.28495.0.